`limit`, `page`, and `next_page` control pagination on both list endpoints (organization and workspace) of Claude Platform's Rate Limits API. The optional `limit` query parameter ranges from 1 to 1,000. Without it, the response holds every remaining entry and `next_page` is `null`. When `limit` cuts the list short, `next_page` contains a cursor. Pass that cursor as the `page` query parameter, keeping the same filters, to fetch the following entries. Loop on `next_page` so that the client collects all of them.